**Q: We're moving our Claude Mythos 5.2 workload from the Claude API to Amazon Bedrock. I assumed I could leave the model name in our config alone. True?**

No, Bedrock is the one platform where the identifier changes. On Amazon Bedrock (bedrock-runtime), Claude Mythos 5.2 carries a prefix:

```
global.anthropic.claude-mythos-5-2
```

Your Claude API config uses the short form:

```
claude-mythos-5-2
```

That short ID also works unchanged on Microsoft Foundry and on Claude Models on Google Cloud, in both the Google managed and the Anthropic managed offerings. A move to any of those would need no rename. Keep in mind that Claude Mythos 5.2 is limited to organizations verified through Anthropic's verification programs.